**`getTicketDetails`, `Updateticket` and `deleteTicket` (Zoom Events API)**

`getTicketDetails`, `Updateticket` and `deleteTicket` are the three Zoom Events API operations on one ticket, addressed by an event ID and a ticket ID. `getTicketDetails` retrieves the ticket with GET, `Updateticket` changes it with PATCH, and `deleteTicket` removes it with DELETE. The partner-built Zoom plugin for Claude lists the update ID with a capital U and a lowercase t.

```
GET    /zoom_events/events/{eventId}/tickets/{ticketId}
PATCH  /zoom_events/events/{eventId}/tickets/{ticketId}
DELETE /zoom_events/events/{eventId}/tickets/{ticketId}
```